**Practice quiz with answers: customer-held buckets and keys in Enterprise Frontier Safeguards**

Each item concerns a platform that uses Enterprise Frontier Safeguards (EFS) and serves its own customers.

**1. True or false: a customer that holds its own bucket must also supply a key.**
False. The customer's key is optional. It matters when the customer needs to be able to revoke it, because the holder of a key can revoke it for the traffic that uses it.

**2. Customers A, B and C send traffic that uses the platform's key. Customer D holds its own bucket and key. Who is affected if the platform's key fails? If D's key fails?**
The platform's failure affects A, B and C, every customer whose traffic uses that key. D's failure usually affects only D. Bucket failures follow the same pattern.

**3. D's team finds Sealed Safety Data in its bucket. Can the team read it?**
No. It holds the platform's prompts and instructions from D's traffic in encrypted form. Part of that text is still visible in two records the team can read: Safety Cases and Transcripts (readable copies of prompts and responses).

**4. The platform appends a paragraph of instructions to each of D's user messages. Does it appear in D's Transcripts?**
Yes. Transcripts show user messages with any text the platform adds to them, as well as Claude's responses and tool calls with their results.

**5. The platform wants to keep its prompts from customer E. Who should hold the bucket for E's traffic?**
The platform should hold it.